**When a site emails a code in the middle of a browser task**

A login sometimes depends on a code delivered to an inbox. If email is among the user's connected apps, Claude can search there for the code and present it for the user's approval. Claude Desktop has to be open on a macOS or Windows computer, and the work must be a chat or a Cowork task. This handling of one-time codes belongs to sign-in for Claude in Chrome, and it is unavailable for certain organizations, HIPAA-enabled ones among them.